The migration from Claude Fable 5.1 to Claude Fable 5.2 includes a five-item review, done after the model ID changes from `claude-fable-5-1` to `claude-fable-5-2`:

1. Check whether your code edits conversation history, if it builds the `messages` array itself.
2. Check model switches made by a router or fallback.
3. Replace the `computer_20251124` computer use tool with `computer_toolset_20260801` on platforms other than Amazon Bedrock.
4. Set the advisor tool's `model` to `claude-fable-5-2` or `claude-mythos-5-2` when Claude Fable 5.2 is the executor.
5. Rerun your evals, with an effort sweep that starts at `high`.